Tomás wants to email a moving, adjustable artwork to his sister, who won't install anything or unzip a folder of files.

The HTML artifact described in the algorithmic-art skill (from Anthropic's anthropics/skills repository) suits that need. The skill asks Claude to put everything in one file: p5.js loaded from a CDN, the drawing algorithm, the parameter controls and the user interface. The file is meant to work immediately in claude.ai artifacts or in any browser, with no setup.

To keep it that way, the skill marks a rule as critical: everything goes inline, with no external files and no imports except the p5.js CDN. Styles and scripts sit inside the HTML itself. The p5.js library is the one piece fetched from elsewhere, so Tomás sends a single attachment and his sister opens it in her browser.